Hana is building a tool for tennis coaches that analyzes a player's serve frame by frame during a live call, then draws the player's video in an unusual layout of her own design. She wonders whether a ready-made call screen could save her time.

According to the pre-built video UI guide in the Zoom plugin for Claude, it is the wrong fit. The guide says to skip the Zoom Video SDK UI Toolkit, Zoom's set of pre-built interface components, and use the raw Zoom Video SDK in four cases: when a project needs complete custom UI control, when it builds non-standard video experiences, when it needs access to raw video or audio data for processing, or when it wants a custom rendering pipeline. Hana needs raw video for her analysis and her own layout, so she builds on the raw Video SDK.